Marisa runs a small pottery studio and wants more people on her mailing list before she opens bookings for evening classes. She already uses Claude and wonders whether a ready-made add-on exists for this kind of work.

Email List Growth - Automations.app is a plugin listed in the Claude marketplace on claude.com. It bundles 16 skills, each aimed at some part of growing an email list. Among them are `email-list-growth-audit`, `ebook-lead-magnet-builder` and `email-signup-landing-pages`.

To install it, Marisa opens the listing at https://claude.com/marketplace/plugins/email-list-growth-automations-app and selects the "Add to Claude" button, which opens in a new tab. That one plugin carries all 16 skills.